**Why an unrequested detail shows up in Claude's replies**

A customer leaves a coffee review, asks for no advice, and Claude's draft reply includes a brewing tip anyway. One possible cause is in the prompt: every sample reply there closes with such a tip. The same effect explains a welcome result, where drafts stay brief because all the samples are brief. Both outcomes come from how examples work in a prompt on Claude Platform, where Claude can copy anything the examples have in common, including accidental patterns.